A developer who wants to study the Claude API, check their understanding along the way and finish with a completion badge can do so on Claude Academy. The course that offers this is called "Building with the Claude API". Learners meet eight quizzes over its length. After the last teaching module, which covers agents and workflows, they reach a final assessment, and the completion badge is the last item in the course.